**I spend most of my day in a coding assistant and I'm starting to work with Amazon SageMaker AI. Is there anything in the Claude plugin marketplace aimed at that?**

Yes, the Claude plugin marketplace on claude.com lists a plugin called SageMaker AI. According to its listing, the plugin helps you build, train, and deploy AI models, and it does so by bringing "deep AWS AI/ML expertise" (AI/ML meaning artificial intelligence and machine learning) directly into your coding assistants. The listing gives its scope as "covering the surface area of Amazon SageMaker AI," so the plugin is described as spanning that AWS offering broadly. These descriptions of purpose and coverage are the listing's own claims.